**`404` on one ID: check it, with one exception**

A `404` for a single project or tag key in the Claude Admin API's project tags beta means that the API can't find it, so check the ID. Projects created moments ago are the exception: they can return `404` for a short time. Send that request again from your own code, because the SDK doesn't retry it. Any other `404` error for a project shouldn't be retried.